**`GET /v1/compliance/apps/sessions/local/{session_id}`**

This Compliance API endpoint returns the metadata of one session run on a Claude Enterprise user's machine. The response is the session object that the list endpoint returns, with no envelope and no transcript content.

```bash
curl --fail-with-body -sS \
  "https://api.anthropic.com/v1/compliance/apps/sessions/local/clls_01HxKpLmNoPqRsTuVwXyZaBc" \
  -H "x-api-key: $ANTHROPIC_COMPLIANCE_ACCESS_KEY" \
  -H "anthropic-version: 2026-10-21"
```

A malformed ID returns 400 Bad Request. One 404 Not Found covers four undistinguished cases: the session is outside the organizations the key can read (including under another parent organization), it does not exist, zero data retention is in effect for it, or every call has aged past retention.